When a tear sheet overflows its target length, squeezing fonts or margins below the template minimums is ruled out by the S&P Global plugin's tear-sheet skill. Content is cut instead, following a numbered list in the reference file for that audience, which also sets the default page length. The order is strict: the first listed section must be cut entirely before the second is touched. In the anthropics/financial-services repository, this instruction appears under the label page budget enforcement.